# Should you take "AI Fluency for Scientists (beta)"?

Claude Academy offers a course called "AI Fluency for Scientists (beta)". Four checks will show whether it suits you.

**Your field.** The course is meant for working scientists in the life sciences. Bench researchers, computational researchers and clinical researchers are all in its audience.

**Your background.** You need no experience with AI to begin.

**Your time.** There are 40 lessons, adding up to about 3 hours. A single lesson takes between 2 and 7 minutes, and most lessons are hands-on exercises that you carry out in Claude. The course awards no completion badge, so it is the wrong choice if a badge is what you are after.

**Your goals.** Take the course if one of these needs is yours:

| Your need | What the course teaches or has you build |
|---|---|
| Analysis help on sensitive data | How to get that help without sharing the data |
| Answers that you can verify | How to ask for answers with the code, assumptions and sources shown |
| Delegating more than a single step | How to hand off a whole workflow and test whether you can trust the result |
| An end to explaining your research repeatedly | A workspace where Claude already knows your research |
| Keeping up with the literature | An agent that finds the new papers in your field and reports to you every week |
| Judging new models | A five-task benchmark that shows whether a new model is better at your work |

The first three rows are abilities that you should have by the end of the course. The last three rows are things that you build along the way.